**Which task fields a loop may read in the latency eval**

Only one field of a task, `user_turn`, is sent to the model in the Claude Cookbooks latency eval. The loop driving the eval may also look at `id`, `type`, `level`, `cluster` and `claim_id`, but `key` and the fields whose names begin with `_` are reserved for the tools and graders. Resampling should be done by `cluster`, which groups pre-screens at one repair shop together and leaves each remaining task in a cluster of its own. These task dicts come from a call in the `desk_agent` package:

```python
load_items("final")
```